A side-by-side test for a database-tuning advisor sends identical requests to five models on the Claude API and changes nothing but the model name. The developer treats the comparison as even, but none of the requests sets the effort parameter, which steers how much a model with adaptive thinking thinks. Each model therefore runs at its own default:

| Model | Default effort |
| :--- | :--- |
| Claude Mythos 5.1 | `high` |
| Claude Fable 5.2 | `high` |
| Claude Opus 5.6 | `medium` |
| Claude Sonnet 5.6 | `medium` |
| Claude Haiku 5.5 | `medium` |

To compare at one level, the developer sets the same effort value explicitly in every request. Before adding another model to the test, the developer checks its default effort, because a model with none listed doesn't support the parameter. Claude Mythos 5.1 requires verification through Anthropic's verification programs.